**CMEK error codes on Claude Tag Bundle additions: one code or several?**

It depends on the organization's relationship to the customer-managed encryption key (CMEK), because the Claude Tag API, in beta for Claude Enterprise organizations, handles two cases differently.

An organization that uses CMEK can receive any of three responses when it adds to a Bundle: `403` `compliance_configuration_restricted`, `400` `cmek_operation_unsupported`, or `400` `cmek_not_ruled_out`.

An organization that is only approved for CMEK, or whose setup means Anthropic cannot rule out such a key, receives `400` `cmek_not_ruled_out`.

Since `cmek_not_ruled_out` appears in both cases, that code alone doesn't tell you which one applies. These responses assume the organization has no restricted compliance configuration, which would take precedence.